**My understanding is that messages between Claude Code sessions are always delivered automatically, whatever permission mode the receiver is in. Right?**

Not quite. Claude Code 2.1.224 added two settings, `crossSessionInbound` and `dialogExpiry`, along with a rule that depends on the receiving session. If that session is running with bypassed permissions, a cross-session message sent to it is held until you approve it. Messages to other sessions are delivered automatically. Your belief therefore holds for most receivers, but a session with permissions bypassed does not get a message from another session until you have allowed it through.